**Q: I maintain a library and was told that Anthropic's vulnerability disclosure window is 90 days. Is that still right?**

That figure is out of date. Anthropic announced an update to its coordinated vulnerability disclosure policy timelines that replaces the single 90-day window with two shorter ones, chosen by severity. High- and critical-severity issues get a 30-day disclosure window, and all other issues get 45 days. In Anthropic's words: "We're shortening our vulnerability disclosure window from 90 days to 30 days for high- and critical-severity issues, and to 45 days for all other issues." The deadline for a given issue therefore depends on how severe it is, and both new windows are shorter than the old one.